**Why Claude asks before permanently deleting files**

If a task such as organizing files calls for permanently removing some of them, a permission prompt shows up first. Claude can't go ahead with the removal until you explicitly consent by choosing "Allow." This requirement covers any files Claude would permanently delete while working on a task, and in Claude Cowork it is called deletion protection.